High usage of the Claude API can surface differently depending on how a request is made. Without streaming, the condition corresponds to HTTP 529. With streaming, it can arrive as an error event within the stream, and that event is named `overloaded_error`. The pairing of the status code and the event comes from the Claude documentation that the July 2, 2024 Claude Cookbook guide on retrieval augmented generation (RAG) relied on.